The file `plugins/healthcare/CLAUDE.md` in the GitHub repository anthropics/healthcare holds the conventions for Anthropic's Claude for Healthcare plugin. Its rule on local data names one location for everything that the plugin's skills and its bundled MCP servers write to disk:

```
~/.claude/data/healthcare/<component-name>/
```

The placeholder `<component-name>` is filled in per component, so each component gets a subdirectory of its own beneath `~/.claude/data/healthcare`.